**How to carry on if you used claude.ai/design**

Claude Design, Anthropic's product for making designs with Claude, had a separate site at claude.ai/design until December 14, 2026. Anthropic closed it that day because designing had moved into Claude and a separate site was no longer needed. These steps are for people who worked on the old site.

1. **Expect the old address to behave differently.** Typing claude.ai/design into a browser, or following an old bookmark to it, now opens Claude.

2. **Deal with any remaining projects before they are deleted.** If you still have projects from claude.ai/design, go to the Help Center. It explains how to move those projects or how to download them. Either action has to happen before the deletion.

3. **Do not plan on recovering chats or comments.** Anthropic states that chats and comments from claude.ai/design "don't move over and can no longer be read." The move and download options in the Help Center concern projects. A comment that a teammate left on the old site, for example, is not readable anymore.

4. **Start new work inside Claude.** You can begin a design in any chat, in Claude Code, or from the Artifacts page. A new design opens on a full canvas.

Of these steps, the second is the time-sensitive one, since projects left over from the closed site are due to be deleted.